**Models that reject `"disabled"`**

The `thinking` type `"disabled"`, which asks the Claude Messages API for no thinking, isn't accepted by eleven models. Each of these returns a 400 error for `thinking: {"type": "disabled"}`:

- Claude Fable 5.2, Fable 5.1 and Fable 5
- Claude Mythos 5.2, Mythos 5.1, Mythos 5 and Mythos Preview
- Claude Opus 5.6 and Opus 5.5
- Claude Sonnet 5.6 and Sonnet 5.5

All eleven use adaptive thinking when the field is left out, meaning that Claude determines whether and how much to think.